A freelance developer builds a tool that writes one-line summaries of meeting notes with Claude Sonnet 5. To check quality, he sends each summary back to Claude Sonnet 5 and asks whether it is right, since that model is already wired into his script.

He has built an LLM judge, a model that checks an answer in an eval and decides whether it's right, but he has made the writer its own grader. It's generally best to grade with a different model from the one that wrote the output, so his judge should be a model other than Claude Sonnet 5. A different judge still needs a reliability test before he trusts it with free text. He should grade a handful of saved answers by hand, compare his grades with the judge's verdicts, and clarify the rubric, the written grading rules, where they disagree.